A front-end designer used to vector graphics plans a smooth little chart for a Claude Code mod that runs in the terminal. The history of Token Weather, a mod in anthropics/claude-code-playground that forecasts context-window use above the prompt, shows why that plan has to change. The original idea for Token Weather drew its chart with the `Svg` element. The terminal can't draw `Svg`, so the build replaced it with a row of block characters, as in this part of the band:

```text
last turns ▁▂█
```

The row charts the last 12 turns. Its bars are relative to the fullest turn shown, which makes growth visible even when the window is mostly empty, while the percentage on the same line is the absolute figure.